Olu, a data analyst on a MacBook, added a small tool server to Claude for Desktop and suspects the app never managed to connect to it. The log folder holds several files, and he isn't sure which to open first.

The one to read is `mcp.log`. Claude for Desktop talks to such servers over the Model Context Protocol (MCP), and `mcp.log` carries the general logging about MCP connections and about connections that failed. That makes it the right place for the question "did the app reach my server at all?"

On macOS the file sits in `~/Library/Logs/Claude`, and on Linux in `~/.config/Claude/logs/`. It differs from the neighboring `mcp-server-SERVERNAME.log` files, which record what a particular server wrote to stderr.